**Q: My plan is to have a Ralph loop end on either "SUCCESS" or "BLOCKED", so the completion phrase covers both outcomes. That should work, shouldn't it?**

It won't. In the Ralph Loop plugin for Claude Code, `--completion-promise` sets the phrase that signals a finished task, and it uses exact string matching. You therefore cannot use it for multiple completion conditions such as "SUCCESS" versus "BLOCKED". For that reason the plugin's README says to always rely on `--max-iterations`, the option that stops the loop after N iterations, as your primary safety mechanism. Its example sets a limit of 20:

```bash
/ralph-loop "Try to implement feature X" --max-iterations 20
```